**Our config file has a pile of Anthropic IDs with no labels. How do I tell which is which?**

Read the prefix. In the Claude Admin API, an ID starting with `user_` is an organization member, one starting with `apikey_` is an API key, and one starting with `wrkspc_` is a workspace. Calls that act on one of these resources take its prefixed ID, as these Python SDK examples show:

```python
client.beta.organization.users.remove("user_...")
client.beta.organization.api_keys.update("apikey_...", status="inactive")
client.beta.organization.workspaces.rate_limits.list("wrkspc_...")
```

The first removes a member, the second deactivates a key, and the third lists a workspace's rate limits. IDs also appear as keyword arguments, for example `user_id="user_..."` when adding a member to a workspace.